The effort selector for Claude Opus 5 was added to the model picker in Claude Desktop v1.24012.9 (2026-07-24), for third-party (3P) deployments. It offers five levels of effort to choose from. The same release stated that extended thinking is always on for Claude Opus 5, so thinking stays enabled for that model.